**I pasted my knowledge graph triples above my question, but I want Claude to stick to them and show which ones it used. What should the prompt look like?**

The Claude Cookbook knowledge graph guide uses a three-part prompt: an instruction, the graph, then the question. In Python:

```python
prompt = f"""Answer using only the knowledge graph below. Cite the specific edges that support your answer.
<graph>
{graph_context}
</graph>
Question: {question}"""
```

Here `graph_context` is the serialized subgraph, one edge per line in the form `(source) --[predicate]--> (target)`. The first sentence restricts the answer to the graph, and the second asks for the supporting edges, which lets you check each claim. The triples sit inside `<graph>` tags, and the question comes last, after `Question:`.